**Q: I take it the pact-coverage agent in the Swagger Contract Testing plugin needs ripwire installed to work?**

It doesn't depend on ripwire specifically. The pact-coverage agent, part of the Swagger Contract Testing plugin in the Claude marketplace, runs Pact consumer coverage using any available code-intelligence or knowledge-graph tool. Its description names ripwire as one example, along with codebase-memory-mcp, repowise, graphify and Aider repo-map, and that list is left open-ended. The agent can alternatively use plain Read/Grep/Glob. The parts of the plugin that are described as using ripwire in particular are the two spec-generation skills, oas-generator and asyncapi-generator.